**`subjectAltName` on an MCP tunnel server certificate**

`subjectAltName` is the extension to inspect for hostnames on a server certificate that you issue for a Claude Enterprise MCP tunnel. With OpenSSL 3, this command displays it from the directory that holds `tls.crt`:

```bash
openssl x509 -in tls.crt -noout -ext subjectAltName
```

The hostname check passes when the output shows, as a `DNS:` entry, each route's hostname or the wildcard for your tunnel domain.